Two kinds of knowledge make good prompts hard to write, in Anthropic's view: a deep understanding of the application's needs, and expertise with large language models. The effort matters because, by Anthropic's account, the quality of a prompt has a significant impact on the results an AI-powered application gets. Faster development and better outcomes were the stated aims when Anthropic streamlined prompt creation and announced prompt generation, testing and evaluation in the Anthropic Console on July 9, 2024.